For tidiness, an engineer on a ferry terminal information kiosk proposes converting every fixed-looking value from Claude's responses into a Java type with a closed list of options. The engineer also asks why the client library didn't do that itself.

The Anthropic Java SDK avoids plain Java `enum` classes on purpose. An `enum` is not trivially forward compatible, meaning code compiled today may not cope with values introduced tomorrow. If the Claude API were updated to respond with a new enum value, an SDK built on closed enums could throw runtime exceptions. The SDK uses open, enum-like classes instead, such as `Model` and `AnthropicBeta`, which can be constructed from any string through `of(String)`:

```java
Model model = Model.of("some-new-model");
```

A home-made closed enum in the kiosk code would bring back the same risk, so any such mapping needs a fallback for values it doesn't recognize.